Newly hired at a museum, Adaeze has been told that the team's Claude setup can check exhibition copy against house standards. Nobody has shown her how to start it, and she wonders whether she must memorize special syntax.

She has two ways in. The `brand-review` skill in the Marketing plugin (from Anthropic's knowledge-work-plugins repository) is triggered when a user runs its slash command, whose argument hint is `<content to review>`:

```
/brand-review <content to review>
```

The skill is also triggered when a user asks in ordinary words to review, check or audit content against brand guidelines. Adaeze can type the command followed by her text, or she can write a request such as "please check this exhibition blurb against our brand guidelines." Either route is listed as a trigger for the same review.